**Q: Can I block a few specific sites for web search in Claude Managed Agents, or only list the approved ones? Anything that tends to trip people up?**

Both directions exist. Claude Managed Agents restricts web search and web fetch with `allowed_domains` rules and `blocked_domains` rules, so a block list is available.

Three things deserve attention. First, these rules have validation errors, so a badly formed configuration can be rejected and your code should handle that. Second, changing the restrictions mid-session has its own documented behavior, which you should check before editing rules on a live session. Third, the domain rules aren't the only controls: `allowed_hosts` and your organization's web settings in the Console also apply in a session. Review all of them together when working out what the agent can reach.